# The IP allowlist object in the Claude API

Get IP Allowlist is a beta endpoint of the Claude API that reports an organization's IP allowlist and whether the list is being enforced. It is called as `GET /v1/organizations/ip_allowlist` with the header `anthropic-beta: admin-ip-allowlist-2026-10-22`. A successful call returns a `BetaIPAllowlist` object made of four fields.

**`type`** holds the string `"ip_allowlist"`.

**`enforcement`** is an object whose own `type` is `"enabled"` when the list is enforced and `"disabled"` when it is not. The field is read-only, and enforcement is switched on or off in the organization's settings. The enabled form also carries an `admin_access` object, which describes where the people who manage the list may open its settings page from, wherever that page is available. The value `any_address` lets them open it from any address, and `listed_addresses_only` requires an address on the list. Neither value exempts API keys from the allowlist.

**`ip_ranges`** is an array of strings. Each string is an allowed range in CIDR notation, and the array is sorted by the text of the ranges.

**`ip_ranges_version`** is an opaque version of `ip_ranges`. A client sends it along with a later replace of the list, so that the replace cannot overwrite a change made after the read.

```json
{
  "enforcement": {
    "admin_access": {
      "type": "any_address"
    },
    "type": "enabled"
  },
  "ip_ranges": [
    "192.0.2.0/24",
    "2001:db8::/48"
  ],
  "ip_ranges_version": "308c1d686d21b8f5ba8ad995ce27a5c68ffb2278b0979e6446406b4fdb02a5ae",
  "type": "ip_allowlist"
}
```

In this response the list is enforced, it holds one IPv4 range and one IPv6 range, and its managers may reach the settings page from any address.